**Q: My impression is that the ticket-triage skill only sends a bug to Engineering once it's confirmed and needs a code fix, and that popular feature requests go to Product instead. Have I got that right?**

Yes. The routing rules in the ticket-triage skill of Anthropic's customer-support plugin send confirmed bugs needing code fixes to Engineering, along with infrastructure issues and performance degradation. A bug that still requires investigation goes to Tier 2, the senior support queue.

Product is the destination for feature requests with significant demand, and it also receives design decisions and workflow gaps.